**Decision guide: where user identity belongs in an MCP third-party OAuth flow**

A Model Context Protocol (MCP) server on the 2026-07-28 specification can obtain third-party tokens through URL mode elicitation, a request that asks the client to open a web address for the user. Throughout the flow, the server has to keep track of which user it is serving. Binding each elicitation request to the client and user identity is a MUST for servers. These are the places a developer might consider for that binding.

| Option | Verdict | Reason |
|---|---|---|
| Internal server state | Use it | After generating the authorization URL as an OAuth client of the third-party service, the server stores state that ties the elicitation request to the user's identity. |
| Personal details in the elicitation URL | Prohibited | The URL sent to the client MUST NOT contain sensitive end-user information, including personally identifiable information and credentials. |
| A link that is already authenticated for a protected resource | Prohibited | Servers MUST NOT provide one, because a malicious client could impersonate the user with it. |
| The stored third-party tokens | Bind them too | Tokens are kept securely and attached to the user's identity. |

The specification's non-normative example shows when the tokens get attached. Once the user has consented to scoped access, the third-party authorization server redirects the browser to the MCP server's `redirect_uri`, the address where the flow returns. The MCP server verifies that the `redirect_uri` belongs to it and exchanges the authorization code for OAuth tokens. It then binds the granted tokens to the MCP user identity.